The `claude://` URL scheme belongs to Claude Desktop, which handles those links itself. It is a different scheme from `claude-cli://`, the one Claude Code registers with the operating system so that a clicked deep link opens a terminal session. Claude Desktop supports shareable links that open a Desktop session on a remote machine over an SSH connection. Claude Code's `disableDeepLinkRegistration` setting applies only to `claude-cli://` links and does not cover `claude://`.